A main agent writing a free-text request to a subagent can omit an essential fact. To prevent that, anything indispensable to the subagent's work (an order id or a serial number, for example) is declared as a required tool parameter and forwarded exactly as supplied, while the open text field carries nothing but the question. Anthropic's single-agent-loop-kit describes this in step 4 of its skill, on keeping a subagent as a tool, under the instruction "Make the brief a set of required fields."